Messages can be identical between two Claude API requests and the earlier thinking can still fail to verify. Picture a connector that lands on the second request, or a reconnect routine that derives the system prompt and tool list again. Both parts now differ from what was first sent. Saving the prompt and tool text and resending it, through restarts, resumes and model switches alike, prevents this. The resulting break has kind `multiple` and the pattern word `system_and_tools_changed`.